**Anatomy of a custom browser driver in the Python SDK**

The browser use tool lets Claude navigate and interact with webpages. In the Anthropic Python SDK, the browser toolset class (beta) links Claude to a browser through a driver, the code that operates that browser. A custom driver subclasses `BetaAbstractBrowserToolset20260801` from `anthropic.tools.browser` and implements browser actions as member methods that delegate to your own automation backend.

Three modules supply the imports. The base class and helper types come from `anthropic.tools.browser`, `ToolError` comes from `anthropic.tools`, and the input types plus the tab entry type come from `anthropic.types.beta`:

```python
from anthropic.tools import ToolError
from anthropic.tools.browser import (
    BetaAbstractBrowserToolset20260801,
    BetaBrowserNavigateResult,
    BetaBrowserState,
    BetaScreenshotResult,
    BetaToolsetCallContext,
    BetaURLContext,
)
from anthropic.types.beta import (
    BetaBrowserLeftClickInput,
    BetaBrowserNavigateInput,
    BetaBrowserScreenshotInput,
    BetaBrowserStateTabEntryParam,
)
```

Members such as `navigate`, `screenshot`, and `left_click` share one signature pattern: a `BetaToolsetCallContext` first, then the typed input for that member. For example, `navigate` takes a `BetaBrowserNavigateInput` after the context.

Beyond its actions, every driver needs a state report that lists each open tab and what changed since the previous report. Python drivers provide it as `_browser_state`. Here `self.backend` is your own wrapper around a library such as Playwright:

```python
def _browser_state(self, context: BetaToolsetCallContext) -> BetaBrowserState:
    return BetaBrowserState(
        tabs=[
            BetaBrowserStateTabEntryParam(
                tab_id=tab.id,
                title=tab.title,
                url=tab.url,
                active=tab.id == self.backend.active,
            )
            for tab in self.backend.tabs()
        ],
        state_changes=self.backend.drain_changes(),
    )
```

Each tab entry has four fields: `tab_id`, `title`, `url`, and `active`, a boolean computed here by comparing the tab's ID with the backend's active tab.